**What makes an answer usable in an MCP server evaluation**

The MCP Server Evaluation Guide, part of the mcp-builder skill in Anthropic's anthropics/skills repository, describes how to test whether an LLM can answer realistic, complex questions using only an MCP server's tools. Each test item pairs a question with an expected answer, and the guide sets conditions on that answer.

*Readability.* Answers should generally take a form that a person can read: a name, a datetime, a file name, a message string, a URL, yes/no, true/false or a/b/c/d. Opaque IDs are acceptable, but the guide says the vast majority of answers should be human-readable.

*Stability.* An answer must stay the same over time. The guide directs authors toward old content and "closed" concepts, such as conversations that have ended, projects that have launched and questions that have been answered. A question may also name a fixed time window to insulate it from change. If a question asks for a paper's name, it should be specific enough that the answer is not confused with papers published later.

*Clarity.* Every question must be designed to have a single, clear and unambiguous answer, and that answer must be derivable by using the server's tools.

Four sample question-and-answer pairs in the guide illustrate good practice. The GitHub MCP sample is a multi-hop question that needs deep exploration. The Project Management MCP sample requires understanding context without keyword matching. The Issue Tracker MCP sample is a multi-step aggregation, and the CRM MCP sample synthesizes several data types. Their answers are `Python`, `Product Manager`, `alex_eng` and `Healthcare`. Each is one simple, verifiable value, and all four questions rest on historical or completed data.